**Q: Our users on Claude Desktop started getting a warning after we'd turned off server-side checks for our LLM gateway. How do I make it go away?**

From January 6, 2027, Claude Desktop 19.9903.1 or later warns users wherever `inferenceGatewayAutoModeServerChecks` is `false` and Auto mode is allowed. Claude Code's built-in safety check, which reviews Auto mode's actions in that configuration, ends on February 16, 2027.

Two changes clear the warning. Remove the key once the Auto mode check test passes, meaning the model provider's verdicts come back through your gateway, or turn off **Allow Auto mode** (`autoModeEnabled`). Setting `disableConfigDeprecationWarnings` to `true` only hides the warning, and only until 24 hours before the built-in check ends.